The Stop button in a podcast-editing tool flips to "Stopped" the moment the request succeeds, yet sometimes the agent is visibly still working. The developer suspects that the stop request was lost.

It was queued. In Claude Managed Agents (beta), the call that sends a `user.interrupt` event returns as soon as the events are queued, which can be before the agent applies them. Until the interrupt is applied, the session stays `running` and the event's `processed_at`, the timestamp set when an event finishes processing, stays `null` (`None` in Python).

How long that takes depends on what the agent is doing. A model response in progress stops immediately. While tool calls are running, the interrupt can take longer to apply. A label such as "Stopping" suits the button until the interrupt's `processed_at` has a value.